# Questions about a Claude Desktop device that waits for its bootstrap server

A bootstrap server is the HTTPS endpoint, named by `bootstrapUrl`, that returns a user's Claude Desktop configuration. Version 20.24353.0 or later waits at launch for a valid server connection when the device's own inference connection differs from the one the server last named.

**What makes two connections different?**
Examples are a different provider, address, region, project, or workspace. A key that was rotated or is issued per user can also count, as can an invalid value in the server's connection. Have users restart Claude Desktop once an invalid value is corrected.

**The server is down. Is fixing the connection in the device's profile enough?**
No. `bootstrapEnabled` must also be set to `false`. The app then uses the profile's settings, so the server's restrictions and OpenTelemetry export apply only if you copy them in. Deploy all profile changes together, and keep retention periods out, because the app can delete idle sessions unrecoverably minutes after the restart.

**Who should not use this workaround?**
Organizations that use the Enterprise Admin Console under HIPAA should wait for the outage to end, because the steps turn off the app's HIPAA restrictions. Console organizations that rely on the hooks, restrictions, and other Claude Code settings in the console's JSON should wait too. Those settings don't apply in Claude Desktop while `bootstrapEnabled` is `false`, even when the JSON is copied into the profile.

**How is the workaround undone?**
When the server is available again, set `bootstrapEnabled` to `true`, remove the inference keys from the profile, and have users restart. Afterward, revoke the temporary credential if one was created for the profile.